**"Claude can't see our connected tools today"**

Sales staff at a software vendor report that Claude in Excel sometimes can't reach the outside systems it normally uses. The integrations developer can't reproduce the fault and has been collecting screenshots.

Office agents report MCP server status on the `agent.query` span, the root record of each user turn sent to a custom OpenTelemetry collector. These attributes exist only for Claude account sign-ins and are absent on Amazon Bedrock, Google Vertex AI and gateway deployments:

- `mcp.configured_count`, `mcp.connected_count` and `mcp.failed_count` count servers configured, successfully connected and failed to connect.
- `mcp.fetch_status` is `success`, `error`, `timeout`, `no_auth` or `not_attempted`.
- `mcp.fetch_duration_ms` and `mcp.fetch_http_status` give the MCP registry fetch duration and HTTP status code.
- `mcp.servers`, a [content] attribute, holds serialized server names, tool counts and error messages.

She filters for turns where `mcp.failed_count` is above zero and reads the error messages in `mcp.servers`.